The link between an AWS account and an Anthropic organization is one you can't remove yourself. For zero data retention (ZDR) on Amazon Bedrock, make it to the organization on the Claude API that holds your user profiles, whose IDs you send on end customers' requests. Profiles on Claude Platform on AWS are a separate case: ask your Anthropic account team how to get ZDR. A Bedrock-only company with no organization has its admin create a free account at https://portal.anthropic.com before requesting access, selecting **Company or organization**, and creates user profiles there later.